Customers do not always ask tidy, predictable questions. When a support inbox regularly receives involved or open-ended inquiries, scripted replies and long lists of programmed phrasing variations are what a team would like to avoid. Claude needs neither to address a broad spread of subjects, which is why Anthropic's customer support agent guide names frequent complex and open-ended queries as a consideration favoring Claude over other LLMs (large language models).